The `product` dimension of `filter[]` on the Claude API's beta Get Connector Usage endpoint limits results to a product surface. Its value is one of `chat_cowork_unified`, `chat`, `claude_code`, `cowork` or `office_agent`. The value `chat_cowork_unified` is accepted only where Chat and Cowork unified is available. Calling the endpoint requires a Claude Enterprise plan and an API key with the `read:analytics` scope.

```
GET /v1/organizations/analytics/connectors?date=2026-03-02&filter[]=product:cowork
```